One pasted identifier is off in a tutoring marketplace's Claude Enterprise connection, while the address is fine. The developer edits `tunnel.id` in `values.yaml` and assumes a normal deploy will finish the job.

For an MCP tunnel whose server certificate the setup component issues, that edit isn't enough. Setup stored the domain and ID at its first run, so remove the stored domain and run setup again, even though only the ID is wrong. Docker Compose works the same way, with `TUNNEL_ID` in the first host's `.env`, unless only an added host is wrong.

Setup needs a valid setup token for this run only if you got one for the correct tunnel. On Helm, new pods can't start from the removal until setup passes. Research preview tunnels must be on release 3.0.0 or later for these steps.